Making meeting notes, transcripts and context part of every Claude conversation is the stated purpose of one plugin in the Claude marketplace on claude.com. That description is the listing's own summary of what the plugin offers a user. The plugin is Fathom, and anyone looking for it in the marketplace will find it under the full title "Fathom – Your Meeting Intelligence Layer".